A wedding planner has finished a branching diagram of a couple's big day. The couple should be able to look at it without changing anything, the florist wants a picture, and the venue asks for a document.

The MindMeister MCP server, which connects a MindMeister workspace to an AI assistant and is available as a plugin in the Claude marketplace, handles both kinds of request once the assistant has been authorized. It lets the assistant share mind maps as view-only links, which suits the couple because the link is for viewing. It also lets the assistant export maps in four file formats: PDF, PNG, DOCX or TXT. The planner can ask for a PNG for the florist and a PDF or DOCX for the venue, with TXT as the remaining option. The server's tool list includes `mm_share_links_create` and `mm_maps_export`.